Nine labels are available for sorting support tickets in Anthropic's customer-support plugin. A ticket can be filed as Performance, Data, Security, Integration, Account, Billing, Feature request, How-to or Bug. To help match a message to a label, every category comes with a description and with signal words a customer might use, for example "crash" or "locked out." Together these form the category taxonomy defined in the ticket-triage skill.